A startup founder keeps tweaking her AI product and cannot tell whether each change helps or only feels better. Benjamin Torralbo, who won the "Keep Thinking" Prize at the Built with Opus 4.7 Claude Code hackathon with the home repair app MaestrIA, advises builders: "Eval first, features later." An eval tests output against ground truth, meaning answers known to be right. "The single most important thing I did was build an auditable 9-dimension eval against 12 real cases with ground truth recorded by my dad," he says; his father is a certified Maestro Mayor carpenter. His reason is that "That eval, not my intuition, told me what was working and what wasn't." In another hackathon, he says, the eval would be the first commit.